**I'd love a status deck refreshed on a schedule. Can Claude Desktop on 3P do that, or will Manual mode stop to ask me each time?**

In Claude Desktop on third-party (3P) 19.56994.0 or later, Claude can create and change designs and decks in runs of scheduled tasks. In those versions, **Manual** mode lets Claude create and save designs and decks without asking in a chat or in a scheduled run in the Claude tab.

Certain changes still bring a prompt. Claude asks before uploading an image or a font, for example, and before adding a file directly from one of your folders. Scheduled runs in Code are different: they follow the approvals of Code sessions, where Claude asks before creating and saving.